**Top-level `cache_control` in an agent loop**

`cache_control={"type": "ephemeral"}` can be passed as a top-level argument to `client.messages.create` in the Anthropic Python SDK. Sent on each turn of an agent loop, it keeps prompt caching on throughout the conversation, so tokens from earlier turns are reused instead of reprocessed. `MODEL`, `SYSTEM_PROMPT`, `TOOLS` and `messages` below are the application's own values:

```python
r = client.messages.create(
    model=MODEL,
    max_tokens=2048,
    system=SYSTEM_PROMPT,
    tools=TOOLS,
    messages=messages,
    cache_control={"type": "ephemeral"},
)
```

Caching does not reduce how many tokens are in context.